Render jobs at a small animation studio are tracked by a tool that lives only on the studio's internal network. The pipeline developer wants a Claude agent to answer "is shot 42 done yet?" and wonders how it could ever reach that machine.

MCP tunnels on Claude Platform are meant for this: a tunnel routes traffic to MCP servers inside a private network. The feature is in research preview, so the first step is to request access at https://claude.com/form/mcp-tunnels. Claude Enterprise customers have separate guidance, titled MCP tunnels in Claude Enterprise.

A tunnel only carries traffic and does not host anything. The studio must have one or more MCP servers running in its own network, here one that exposes the render queue. The developer then creates the tunnel in the Claude Console and runs the tunnel stack inside the network with Helm or Docker Compose.